Cleanup of the search index happens even if the scoring loop raises an error in the Claude Cookbook's hybrid search (semantic plus BM25) evaluation for contextual retrieval, published September 13, 2024. The Python code achieves this by wrapping the evaluation in `try` and putting an existence check and a delete call under `finally`. The Elasticsearch index removed this way is named `contextual_bm25_index`, and the guide's run ended by printing `Deleted Elasticsearch index: contextual_bm25_index`.

```python
try:
    ...  # warm-up queries and Pass@k scoring
finally:
    if es_bm25.es_client.indices.exists(index=es_bm25.index_name):
        es_bm25.es_client.indices.delete(index=es_bm25.index_name)
```